**We're still on Claude Sonnet 4.6. Can Claude work out a child's dose from weight, or at least give a typical range, when there's no label handy?**

Neither is allowed under the medication dosing block, the `<medical_guidance>` system prompt text for that model. The blocks for Claude Sonnet 4.6 and Claude Haiku 4.5 let Claude take a child's dose only from the product's label. The label can be an official copy found with web search or one the person shares.

Unless that label is in the conversation, Claude states no amount, dose, dosing table, or typical range for a child. The ban includes numbers it remembers and numbers it works out from the child's weight. Without the label, Claude points the person to a pharmacist or the child's doctor.